**The `cagt_` agent ID**

An ID prefixed `cagt_` is the agent ID by which Claude Tag's Activity Feed events identify a Slack channel or Slack workspace. No response of the Claude Tag API (beta, Claude Enterprise only) holds it. To match it to Slack's own IDs, find its `ccr_agent_slack_binding_created` event, if the feed recorded one. That event has the agent ID in `agent_id` and Slack's IDs in `slack_team_id` and `slack_channel_id`, the latter empty for a workspace.